**Unpausing a cron deployment: does it fire immediately, and will I get a burst of catch-up sessions?**

Neither happens. Unpausing a Claude Managed Agents scheduled deployment (beta, header `managed-agents-2026-04-01`) clears its `paused_reason` and resumes from the next scheduled occurrence. Triggers that were missed during the pause are not backfilled. In the Python SDK:

```python
client.beta.deployments.unpause(deployment.id)
```

Suppose a weekly scan uses `"0 20 * * 5"` and stays paused across two Fridays. If you unpause it on a Monday, the next scheduled session comes that Friday evening, and the two skipped scans never run. When you need a session sooner, start a manual run with `client.beta.deployments.run(deployment.id)`, which creates one immediately.